Claude Opus 5 falls under the Claude API's good-standing rule: on a request to it, the API can drop a thinking block (reasoning from an earlier turn) that another account produced if that account is no longer in good standing. The request doesn't fail. This holds although Claude Opus 5 isn't listed among the models with preserved thinking, the feature that determines which returned thinking blocks a model can use. The Opus models on that feature's list are Claude Opus 5.6 and Claude Opus 5.5.